**I've used the History page in Claude Organization settings for ages, and now it's gone. Was it removed?**

It was moved and renamed, not removed. With the new menu on Team and Enterprise plans, the History page is called Billing history, and it sits in the Spend section alongside Billing and Usage. Select the Spend section's name and look for the new title. If you saved a link to the page, you can continue using it, because the menu change leaves saved links alone. Not every organization has a History page, and the Billing history entry applies only to those that do.